**Q: Before I trim prompts, defer tools and slim down my data tools all at once, what can backfire?**

Each of those Claude API input-token levers can move work instead of removing it. Trimming the prompt, deferring definitions with tool search or instructions with skills, and narrowing data access can all add a call or add tokens somewhere else. The model may also spend turns fetching content that it previously read inline. An agent that once had a policy document in its prompt, for example, may now need a tool call to get the relevant page.

Fewer tokens in the first request therefore doesn't settle the question. Run the changes through your eval, time them, and keep the ones that the results support.